**Java question: where do I track whether the next Claude API call should be a thread "create" or a "continue"? I was about to add a boolean for it.**

Skip the boolean if you use the SDK thread helper, since it keeps that state for you. Message threads are a beta feature in which the server briefly holds the conversation. On the first turn the helper sends a create request. From the second turn on it normally sends continue requests, which contain only the new messages and omit `system` and `tools`, because the thread keeps the values from the create request. The helper also puts the `message-threads-2026-08-12` beta header on every request that uses the thread. To see which response `id` the next turn continues from, call `thread.previousMessageId()` in Java.